**How does Anthropic know my server received a Managed Agents webhook? Is there a confirmation call I'm supposed to make afterwards?**

The HTTP response to the delivery is the acknowledgment. When Anthropic POSTs a Claude Managed Agents event to your HTTPS endpoint, you acknowledge it by returning any status in the 2xx range; 200, 202 and 204 all qualify. An empty body is fine, as in this Flask return:

```python
return "", 204
```

The same response suits a retry of an event you have already processed: recognize its top-level `id`, skip the work, and still answer 2xx. A delivery whose signature fails verification in `client.beta.webhooks.unwrap()` (Python SDK) is different, and a handler can reject it with a 400.